**Getting a blocked user working again without waiting**

A Claude for Government user who has hit a spend limit need not wait for it to reset, provided two conditions hold: the user is not on an Anthropic-managed tier, and the **Let organizations manage their own seat tiers** setting, which a tenant administrator can change, is on. An owner can then wipe the amount counted against the 5-hour and 7-day limits together, and the **Analytics** page still reports that usage afterward. The command, found in the **…** menu on the user's card, is **Reset usage limits**.